As a trial run, a developer at a subtitle-generation company wants to attach a film studio's storage bucket from whichever Anthropic organization is handy, then move it to the right one once everything works.

The first attach is not a throwaway step. Under Enterprise Frontier Safeguards (EFS) on Claude Platform, a customer's bucket, whether Amazon S3 or Google Cloud Storage, is tied to the platform company's Anthropic organization from its first successful attach.

So the developer settles on the organization before attaching anything, and registers the studio's bucket there with the studio's user profile, which can't be added later. During the beta, the company also talks to its Anthropic account team before attaching a customer's bucket, because the attach can affect whether Transcripts and Safety Cases arrive in the organization's buckets, including the company's own.